**Q: I left a connector tool on "Needs approval", so Claude always has to ask me first, doesn't it? It just used the tool with no prompt.**

Not always. If your Claude message box has a permission mode setting, that mode applies to the whole conversation and decides how **Needs approval** tools are handled. In **Manual**, Claude asks before using such a tool. In **Auto**, Claude can use it without asking, unless an automated check flags the action as risky.

New conversations can start in **Auto**, so check the mode before you begin and select **Manual** if you want to be asked. On Team and Enterprise plans, Claude may still ask before using a tool that can make changes, even in **Auto**, unless an admin allows it.